Claude Opus 5.5 at `low` effort trades score for speed compared with `medium`, its default. In Anthropic's measurements, its typical task took 84% less time on DRACO and scored 13.3 points lower. On HLE it took 30% less time and scored 3.4 points lower. On an internal set of physics problems it took 47% less time and scored 14.0 points lower. The tests used 3, 3, and 4 attempts per task respectively.